Fatima wants every accountant at her firm to have one particular plugin from the company's shared collection, while other staff can take it or leave it. Her workaround has been to duplicate the entire collection for the accounting group.

The Enterprise Admin Console for Claude Desktop 3P makes the copy unnecessary. A group's permission policy, which holds the settings that differ for that group, has **Installation by plugin** tables under **Plugin marketplaces**, shown while **Also include the organization’s marketplaces** is selected. Fatima enters the plugin's name as written in `marketplace.json` and chooses a level, such as **Required**. All other plugins stay at their organization-wide level.

Before she does this, every device has to be updated to Claude Desktop 20.3155.0 or later. An earlier version adds no plugins at all from a marketplace that has such a level.